Who runs the file that creates the Amazon S3 bucket and a key and gives Anthropic access? A cloud admin does, using the setup file from the Claude Console. Who reviews Safety Cases later? The organization's own reviewers. Connecting the bucket, attaching any key and enabling each workspace fall to an Organization Admin in the Claude Console. These three roles staff an Enterprise Frontier Safeguards (beta) setup on Claude Platform on AWS.